Every quarter, a hospital equipment distributor compares several hundred product manuals against its own spec sheets. Its developer wrote a script that launches helpers, gathers their answers and merges them, and the chat window freezes until the script finishes.

Claude Managed Agents (beta, header `managed-agents-2026-04-01`) can take over that orchestration with dynamic workflows. The agent writes a workflow, meaning a program that runs many agents in phases and combines what they return. The server then executes the program in the background, and that execution is called a workflow run. During the run, the agent that wrote the program is free to keep working or to end its turn.

The feature is controlled by the `workflows` setting in the agent's `multiagent` block, with `type` set to `"multiagent_20261001"`. That type is not available on Amazon Bedrock.